Compliance roles are exposed by Anthropic's Compliance API through three GET endpoints nested under an organization, which `{org_uuid}` identifies. "List Compliance Roles" returns the organization's roles. "Get Compliance Role" returns a single role selected by `{role_id}`. "List Compliance Role Permissions" returns the permissions that belong to that role.

```http
GET /v1/compliance/organizations/{org_uuid}/roles
GET /v1/compliance/organizations/{org_uuid}/roles/{role_id}
GET /v1/compliance/organizations/{org_uuid}/roles/{role_id}/permissions
```